`output-300k-2026-03-24` names the beta that lets requests in Claude's Message Batches API, which runs Messages API calls asynchronously, set `max_tokens` as high as 300,000. It works only on supported models, and Claude Opus 5.6 and Claude Sonnet 5.6 are left out. With the Go SDK, the batch is created through `client.Beta.Messages.Batches` and the name is placed in `Betas`:

```go
batch, err := client.Beta.Messages.Batches.New(ctx, anthropic.BetaMessageBatchNewParams{
    Betas:    []anthropic.AnthropicBeta{"output-300k-2026-03-24"},
    Requests: requests, // each targets a supported model
})
```